Finding which version of a memory is current takes a comparison, because no memory version is flagged as the latest. The version whose `memver_...` ID matches the one recorded on the memory is the one holding its present content. For memories (text documents in a memory store) managed by the Anthropic Terraform provider, that ID is exposed on `anthropic_beta_memory` as the read-only `memory_version_id`.